# Design note: loading saved values in a Claude Code mod that may run in the cloud

**Problem.** Our Claude Code mod saves a count in `$.store`, the plugin's key-value store, and draws it from `$.state`, the reactive state that lasts for one session. The loader that bridges the two can't assume that the key exists.

**Why a key can be absent.** In an Anthropic-hosted cloud environment, Claude Code writes `$.store` to the VM that runs the session. If the mod saved a key only on some other machine or VM, `$.store.get` resolves to `undefined`. Two ordinary situations cause this:

- The user starts a new cloud session, which has none of the values saved by earlier local or cloud sessions.
- The user reopens a session whose VM was reclaimed. It comes back on a fresh VM, without the values that the same session saved earlier.

**Decision 1: every read has a default.** The JavaScript loader falls back to 0:

```javascript
import { atom, update } from 'claude-code'

const count = atom({ plugin: 'hello-tabs', key: 'count' }, 0)

async function loadCount($) {
  const saved = Number((await $.store.get('count')) ?? 0)
  await update($, count, () => saved)
}
```

**Decision 2: one loader, two hooks.** `loadCount` is called from `session.start` and from `classic.SessionStart`, the event fired when `/clear`, `/resume`, or `/branch` resets `$.state`.

**Decision 3: save on every change.** `session.start` fires before the first prompt and again whenever the module reloads, so the loader repeatedly writes the stored value over the live one. The button therefore updates the store on each press:

```javascript
onPress: async () => {
  const saved = Number((await $.store.get('count')) ?? 0)
  await $.store.set('count', saved + 1)
  await update($, count, () => saved + 1)
}
```